The sandboxed Bash tool built into Claude Code restricts shell commands, but anyone who can choose the commands Claude runs can get around it, for example through a malicious repository. Other risks remain under every isolation approach, including the sandbox runtime, containers, virtual machines, and cloud sessions. A session that can reach the network can leak data Claude can read, and a session that can write to your project directory can change the code in it.